**`toolSearchEnabled` default in Claude Desktop v18.57950.1**

`toolSearchEnabled` is the Claude Desktop managed configuration key that governs tool search. Release v18.57950.1, dated 2026-12-08, changed what happens when an administrator leaves the key unset: tool search became on for most gateways. The change covered most gateways, not every one. Setting `toolSearchEnabled` to `false` keeps tool search off.